**Worked example: live text and token counts from one Claude Managed Agents stream**

A developer building a support console on Claude Managed Agents (beta) wants replies to appear as they are generated, with token counts for each model call.

For the live text she uses event deltas, which are preview events that exist only on the stream. A connection gets them only by opting in, and both session-level and per-thread streams can do so. The parameter's spelling depends on the client:

| Client | Name |
| --- | --- |
| Base name | `event_deltas` |
| curl | `event_deltas[]` |
| CLI | `--event-delta` |
| Java, PHP | `eventDeltas` |
| C#, Go | `EventDeltas` |

Once opted in, she receives two extra types. When `event_start` arrives, she reads the upcoming event's `type` and `id` and creates a placeholder under that `id`. Each `event_delta` brings a further piece of content along with an `event_id` (Java `eventId`, PHP `eventID`, C# and Go `EventID`), and she appends the piece to the matching placeholder. These two names have no dot, unlike the `{domain}.{action}` names of persisted events.

For tokens she uses span events, the markers that wrap activity for timing and usage tracking. `span.model_request_start` tells her that an inference call began. `span.model_request_end` tells her that it completed and supplies token counts in `model_usage` (`modelUsage` in Java and PHP, `ModelUsage` in C# and Go).

Later she lists the session's event history and finds no deltas in it. That is expected, as the server never persists them.